The `crossbeam-co-sell-copilot` skill, part of the Crossbeam Skills plugin in the Claude marketplace, helps a sales rep win, unblock or break into an account by bringing in the right partner. According to the plugin's listing, it does three things: it finds who can help, works out the specific co-sell play (the plan for selling together with that partner), and drafts the outreach that gets the play moving.